**Q: My script updates a memory through Anthropic's beta API on every run, and often the update changes nothing at all. That means each run piles another version onto the history, right?**

No, only real changes count. In Anthropic's beta API for memory stores, every change to a memory adds exactly one memory version, the record of that change. When you update a memory and nothing changes, the memory doesn't get a new version.

So if your script runs five times and only one of those updates alters the memory, the five runs add one version between them. You can look at a store's versions with this request:

```
GET /v1/memory_stores/{memory_store_id}/memory_versions
```